Mei opens Claude Code dozens of times a day in a large game codebase. Two small waits bother her: the pause before she can start typing, and the lag before file names show up when she refers to a file.

Claude Code 2.1.47 addressed each one. Startup performance improved because the release deferred the execution of SessionStart hooks, which reduced time-to-interactive by about 500ms.

File references use `@` mentions, where typing `@` brings up file suggestions. In 2.1.47 those suggestions began to appear faster through two techniques: pre-warming the index on startup, and session-based caching with background refresh. Both changes are listed as performance improvements in the 2.1.47 release notes.